**Claude Opus 5.5 and the quiet-agent reminder: results**

Claude Opus 5.5 is the model on which Anthropic measured the quiet-agent reminder, a beta technique on the Claude API. The reminder is a turn-scoped system message (one that applies until the next user message) sent after several tool-calling steps show the user nothing. Two results came out of the testing. The share of coding tasks that included a long silent stretch dropped by roughly half. Cost showed no measurable change. Both findings describe Claude Opus 5.5 on coding tasks.